No token has ever passed the access rule that a developer wrote for a construction-site diary summarizer on Azure Container Apps, although the client ID in it is correct. The rule tests `azp`. Decoding the Microsoft Entra token reveals `"ver": "1.0"` and no `azp` claim at all.

In Workload Identity Federation (WIF), an Anthropic federation rule lists claims that the presented token must match, and a rule naming a claim that the token lacks can never pass. Entra's two token versions name the client ID differently: v2.0 tokens put it in `azp`, while v1.0 tokens put it in `appid`.

A `ver` of `1.0` means that settings written for v2.0 cannot be assumed to fit. A rule that matches the client ID must use `appid`, and `issuer_url` and `audience` must be checked against the decoded `iss` and `aud`, which have to match exactly.